`workspaceVmDiskSizeGB`, the key that sets the size of each user's disk for Claude's working files in Claude Desktop on third-party (3P) deployments, calls for storage planning. Administrators should allow for the full size, both on devices and in backups. Deleting files may not free space on the device. On Windows with under 20 GB free, restarting Claude a few times can free it. When under 5 GB is free, the app may clear the caches of idle tasks and old temporary files.